A school-timetabling vendor is deciding how narrowly to admit its Azure services to the Claude API. One engineer proposes checking the individual service, another the shared application, and a third the company directory.

Under Workload Identity Federation (WIF), a federation rule matches claims in the Microsoft Entra ID token. For v2.0 tokens the proposals map to three claims:

- `oid`, the managed identity's object ID, authorizes one specific managed identity and is the default.
- `azp`, the caller's client ID, authorizes every workload that shares one app registration. For a managed identity it is unique to that identity, so matching it is equivalent to matching `oid`.
- `tid`, the tenant ID, adds only defense in depth, because the issuer URL already pins the tenant.

Since the vendor's services use managed identities, switching to `azp` would not widen access. Whichever claim is chosen, the rule's `audience` must equal the token's `aud` exactly.